**Q: Surely if Claude has a search tool it'll search for any sports question? Has anyone seen it distinguish between them?**

It did distinguish in the Claude Cookbook "Tool choice" notebook. There, Claude Haiku 5.5 had a mock `web_search` tool and `tool_choice={"type": "auto"}`, which leaves tool use to Claude. The system prompt gave today's date and said to search only for queries it could not confidently answer.

Asked "Who won the superbowl in 2022?", Claude Haiku 5.5 answered directly with no tool call, just as it did for "What color is the sky?". Asked "Who won the most recent Miami Grand Prix?", it called `web_search`, because it could not be sure that its knowledge was current.